Summary indexing and re-ranking with Claude are the two advanced techniques in the Claude Cookbook guide on Retrieval Augmented Generation (RAG), published July 2, 2024. Both are there to improve on a basic RAG pipeline. Summary indexing appears alone in Level 2 of the guide, and Level 3 adds re-ranking with Claude on top of summary indexing.